**Q: Writing an MCP server. How do I advertise that clients can watch individual resources for updates?**

Declare `"subscribe": true` inside your server's `resources` capability:

```json
"resources": { "subscribe": true }
```

In the Model Context Protocol (MCP), version 2026-07-28, this flag is how a server states that it supports update notifications for individual resources. Clients that want to watch specific resources send a `subscriptions/listen` request naming the resource URIs in the `resourceSubscriptions` filter. Your server then delivers `notifications/resources/updated` on the resulting stream each time one of those watched resources changes, so be ready to send that notification if you declare the flag.